Halving the price of cached prompt reads, from $0.20 to $0.10 per million tokens, is the one rate change between Claude Sonnet 5 and the later Claude Sonnet 5.5 and Claude Sonnet 5.6. The multiplier on base input for cache hits and refreshes goes from 0.1x to 0.05x. The four other USD rates per million tokens are common to the three models: $2 for base input, $10 for output, $2.50 for 5-minute cache writes and $4 for 1-hour cache writes.